**Timeline: a sarek analysis from configuration to publication**

This sequence follows the later stages of a variant-calling project under the nextflow-development skill, which belongs to the bio-research plugin in Anthropic's knowledge-work-plugins repository and runs nf-core pipelines with Nextflow. It begins once the samplesheet, the CSV file that lists the samples, exists.

**First: identify the candidate genome.** The common references in the skill are matched to organisms. Yeast data uses R64-1-1, fly data uses BDGP6 and mouse data uses GRCm39. GRCh38 is listed for human, and GRCh37 is labeled legacy.

**Second: pause for the user.** The skill instructs Claude to get confirmation on two matters before the pipeline runs on real data. The user confirms the reference genome, and then the pipeline-specific option. For sarek that option is the tools. The same pause covers the aligner in an rnaseq project and the read_length in an atacseq project.

**Third: add resource limits if they are needed.** The skill's example caps a run at 8 CPUs, `'32.GB'` of memory and `'24.h'` of time:

```bash
--max_cpus 8 --max_memory '32.GB' --max_time '24.h'
```

**Fourth: run the pipeline and verify its outputs.** These correspond to the end of Step 5 and to Step 6 of the skill's workflow.

**Last: cite the pipeline when publishing.** The skill directs authors to cite the appropriate nf-core pipeline, here sarek, and notes that every nf-core repository provides its citations in a file named CITATIONS.md.